Kwame maintains a build dashboard and wants to feed Claude a failure summary from a generator rather than a fixed string. His draft yields a flat dict with just a role and some text, and he is unsure whether that layout is right.

For `ClaudeSDKClient.query()` in the Python Agent SDK, a user message yielded from an async generator has two levels. The outer dict holds `"type": "user"` and a `"message"` key. The inner dict under `"message"` holds `"role": "user"` and the `"content"`:

```python
import asyncio
from claude_agent_sdk import ClaudeSDKClient


async def message_stream():
    yield {
        "type": "user",
        "message": {
            "role": "user",
            "content": "Three tests failed after the merge. Suggest likely causes.",
        },
    }


async def main():
    async with ClaudeSDKClient() as client:
        await client.query(message_stream())
        async for message in client.receive_response():
            print(message)


asyncio.run(main())
```

The word `"user"` therefore appears twice, once as the outer type and once as the inner role. Everything Claude should read before it answers goes into that single message.